**Q: C# MCP server. Where should logs go?**

Send them to stderr or to files, using a logging library that supports one of those destinations. That is the recommended practice for a Model Context Protocol (MCP) server written in C#. It matters most with the STDIO transport, because anything written to standard output (stdout) corrupts the JSON-RPC messages and breaks the server, which is why `Console.WriteLine()` and `Console.Write()` are forbidden there. A library configured for stderr or a log file keeps your diagnostics off stdout. HTTP-based servers have more freedom, since standard output logging doesn't interfere with HTTP responses.